Applying `settings = {}` to the Terraform resource `anthropic_beta_claude_tag_slack_workspace` clears the Slack workspace's Claude Tag settings. Do it before destroying the resource if you want them cleared, because a destroy alone leaves them in place.

```hcl
settings = {}
```

This apply carries two risks. It can turn Claude on or off across the workspace, since `enabled` is among the cleared settings. It also fails when the workspace stores a restricted runner pool. The Claude Tag API is in beta for Claude Enterprise organizations only.